# Design note: retiring two Admin API keys in our internal tooling

**Background.** Admin API keys let programs manage a Claude organization. We have two to replace. The workspace sync job uses a Console Admin API key for our Claude Console organization. The group report uses an older key that reads several organizations under our parent organization.

**Sequence.** Both replacements run in the same order: create the new key, switch the program to it and check the result, then delete the old key. The middle step is a gate. The job's owner confirms that calls succeed with the new key, and nobody deletes the old key until then.

**Workspace sync job.** The new key comes from the Claude Console key-creation steps. After the gate passes, we delete the old Console Admin API key on the Claude Console's Admin keys page, https://platform.claude.com/keys/admin-keys.

**Group report.** A replacement that reads other organizations must be created under Centralized Management. Two conditions apply to the parent organization:

* It is enrolled in Centralized Management.
* It includes a Claude Enterprise organization.

If both hold, we create the key on the API keys page of admin.claude.com (https://admin.claude.com/api-keys), under **Identity and access**. A key with group scopes only needs a parent organization owner or admin, whereas Compliance API scopes need a parent organization owner.

**Fallback.** If either condition fails, we create a key in each organization, and the report has to hold one credential per organization. A new key made in claude.ai can't stand in for the old one alone, since it covers only its own organization. Existing keys from claude.ai or the Claude Console that work across all organizations keep that access, so the current key keeps its reach while we decide.